A network technician for a chain of clinics is asked by a developer which address the company's Zoom diagnostic page should aim its tests at. The developer wants to put the answer in the app's configuration.

The setting is `PROBE_DOMAIN`, an optional key in the `.env` environment file. The probe-sdk skill reference in the partner-built Zoom plugin for Claude (GitHub repository anthropics/knowledge-work-plugins) describes it as the domain target for diagnostic probes run with Zoom's Probe SDK. Its value is usually `zoom.us` or the organization's approved diagnostic domain:

```bash
PROBE_DOMAIN=zoom.us
```

If the technician's company has an approved diagnostic domain, that domain goes in place of `zoom.us`. Like the other optional Probe keys, `PROBE_DOMAIN` is an app-level convention, and the SDK itself does not require it.